**`.claude/settings.local.json` and the repository root**

`.claude/settings.local.json` loads from the root of the git repository, even when Claude Code starts in a subdirectory. This differs from `.claude/settings.json`, whose keys come from the current working directory's `.claude/` folder with no fallback to parent directories. The repository-root rule has exceptions: in some cases, such as on Windows, Claude Code doesn't use the repository root for this file.